**Q: I assume the value screen in the idea-generation skill (anthropics/financial-services) is purely valuation multiples. Correct?**

No, it also covers cash flow, dividends and insider activity. Three of the six criteria in the skill's value screen are multiples: P/E (price to earnings) below the sector median, EV/EBITDA (enterprise value over earnings before interest, taxes, depreciation and amortization) below its historical average, and price/book below 1.5x. The other three are a free cash flow yield above 5%, insider buying in the last 90 days, and a dividend yield above the market average. The benchmarks differ from one criterion to the next: P/E is compared with the sector, EV/EBITDA with history, and dividend yield with the market.